Before wiring a vendor's ticketing server into the help desk's AI application, a support engineer named Diego wants to ask it one simple thing: what do you support? He is unsure which arguments such a first message needs.

In the Model Context Protocol (MCP), version `2026-07-28`, the message is a `server/discover` request, which every server must implement. Its `params` need only `_meta`, the metadata object that accompanies every MCP request:

```json
{
  "jsonrpc": "2.0",
  "id": 1,
  "method": "server/discover",
  "params": {
    "_meta": {
      "io.modelcontextprotocol/protocolVersion": "2026-07-28",
      "io.modelcontextprotocol/clientInfo": {
        "name": "example-client",
        "version": "1.0.0"
      },
      "io.modelcontextprotocol/clientCapabilities": {
        "elicitation": {}
      }
    }
  }
}
```

The three fields state the version Diego's client speaks, its name and version, and what it can handle. Here `"elicitation": {}` declares that it can gather additional user input when the server asks. Sending this request is optional for clients, and the reply contains the server's identity, capabilities and supported versions.